**We've had teammates deploy our Zoom web integration with the wrong server headers and only notice later. Can the app itself flag that at startup?**

It can. The Zoom plugin's SharedArrayBuffer guide, in the anthropics/knowledge-work-plugins repository, shows two checks to run before initializing the Zoom SDK:

```javascript
// Before initializing Zoom SDK
if (typeof SharedArrayBuffer !== 'function') {
  console.warn('SharedArrayBuffer not available. HD features will be limited.');
  console.warn('Enable COOP/COEP headers on your server.');
}

// Check isolation status
if (!window.crossOriginIsolated) {
  console.warn('Page is not cross-origin isolated.');
}
```

When SharedArrayBuffer, the shared-memory API, is missing, the app warns that HD features will be limited and points to COOP/COEP, meaning the `Cross-Origin-Opener-Policy` and `Cross-Origin-Embedder-Policy` headers. When `window.crossOriginIsolated` is falsy, a separate warning says the page is not cross-origin isolated.